Two colleagues at an insurance software firm refer to the same test differently. The analyst has a short key from a chat message, while the automation engineer has an identifier for the test's row in the current round of manual testing. They want to know which one Claude needs to update the result.

Either works. In TestDino's manual-run tools, the `rtcRef` parameter points to a test case within a run, and the testdino-manual-runs skill from the TestDino plugin says it can take three forms:

- the run test case row ID
- a case key such as `TC-156`
- the underlying test case ID

The analyst can therefore write a request with the key she has:

```text
mark TC-156 as passed in RUN-12
```

Whichever form is used, the skill tells Claude to call `list_run_test_cases` before changing the case with `update_run_test_case`.